A Claude Managed Agents coordinator (beta) of type `multiagent_20261001` may hand work to an agent that appears nowhere in its roster. That happens because, unless told otherwise, the coordinator is allowed to define agents of its own and delegate to them. These self-defined agents use the same model as the coordinator and carry every tool that it has. The setting behind the behavior is `subagents.inline_agents`, which is active without being written into the configuration.